**Q: Our agent mostly re-reads a cached prompt. Does that change how Claude Fable 5.2 compares with Claude Opus 5 on price?**

It works in your favor on that one line. Prompt cache reads cost $0.20 USD per million tokens on Claude Fable 5.2, down from $0.50 on Claude Opus 5. The other two rates go up: input is $8 per million tokens instead of $5, and output is $40 instead of $25.

As an illustration, 100 million cache-read tokens cost $20 on Claude Fable 5.2 and $50 on Claude Opus 5. One million output tokens cost $15 more on Claude Fable 5.2. The overall effect depends on your mix of input, output and cache reads.